**Q: My manager believes a well-phrased prompt can fix any slowness in our Claude API integration. True?**

Only partly. Wording shortens some parts of the wait and leaves others untouched, so it's a limited lever. `/claude-api latency-optimize` handles it under its Output tokens lever, one of the categories of change that it evaluates. For a team that has settled on a model and effort level, it starts by stating where wording can help in that specific code and where it can't. Profile first to learn where your time goes. Then treat any rewording as a proposal until your eval shows that quality held and a measurement on your workload shows that the wait fell.